A business owner with no HubSpot connection can still get leads scored and ranked. A CSV export works, and so does a rough list, either pasted in or uploaded. Claude is instructed to apply the same scoring and write the same talking points, then return the ranked call list in chat plus a file rather than writing to the CRM. This is the "No HubSpot?" path of the `lead-triage` skill in Anthropic's Small Business plugin.